**Writing the dependency note for a fleet maintenance tool**

Before a trucking company's architecture review, a developer must list each platform capability that the maintenance agent relies on, with its release status and where it runs. The agent, built on Claude Managed Agents, has to answer dispatchers while long diagnostic lookups continue.

The capability to list is async tools, which let the agent keep working and respond to messages while its tool calls run. The entry has three parts:

- **Status:** beta, on select models.
- **Required beta header:** `managed-agents-2026-04-01`.
- **Platforms:** Claude API, Claude Platform on AWS, and Claude Models on Google Cloud (Anthropic managed), in beta on all three.

Model coverage differs by platform, since Claude Platform on AWS doesn't list the Claude Mythos models. Creating a session with `async_tools` set to `{"type": "enabled"}` turns the feature on.